Omar's background test jobs normally finish in five minutes, so a hang should be noticed well before half an hour passes. He uses `/goal` in Claude Code to keep Claude working toward a condition, and he wants stuck jobs examined sooner.

The setting he needs is `CLAUDE_CODE_GOAL_CHECKIN_MINUTES`. It controls the first interval for check-ins, the prompts in which Claude Code asks Claude to review background work that is holding up the goal. Claude Code uses his value in place of the 30-minute default and scales the later intervals with it. Because the waits double up to four times the first interval, a value of `10` gives 10 minutes, then 20, then every 40.

A value of `0` turns check-ins off, and it also turns off the goal's automatic retries after failures such as an overloaded server. Check-ins require Claude Code v2.1.234 or later.